**Q: My manager wants one exact token figure for our migration. Will the Claude Code Migration Kit feasibility report give me that?**

It is not allowed to. The "Cost & duration" section required by `prompts/00-feasibility.md` in Anthropic's Claude Code Migration Kit is a banded, order-of-magnitude token estimate derived from the surveyed repository. A precise number is forbidden because, in the prompt's words, "precise predictions will be wrong and erode trust."

What you can show your manager are the bands and the drivers behind them: file count × review topology × referee price. Review topology means the roles working on each unit, which are an implementer, two reviewers and a fixer. After that, the report lists estimated wall-clock minutes and active-attention minutes for each step.